**Lab exercise: trace three turns of a message thread**

*Setup.* A recipe bot calls the Claude Messages API with message threads, which keep the conversation on the server for a short time. The feature is in beta on the Claude API, Claude Platform on AWS, Claude Models on Google Cloud (Anthropic managed) and Microsoft Foundry. Requests need the `thread` parameter and the header `message-threads-2026-08-12`.

*Task 1.* For each of three turns, state the `thread` value and what else is sent.

*Answer.*
- Turn 1 sends `"thread": {"type": "create"}` with the full conversation, `system` and `tools`. The API stores it all, Claude's reply included, under the response `id`.
- Turn 2 sends `"thread": {"type": "continue", "previous_message_id": "<id of response 1>"}` with only the messages since response 1. It omits `system` and `tools`, since the thread retains the create request's values.
- Turn 3 looks like turn 2 but points at the `id` of response 2. Each new response supplies the `id` for the next turn.

*Task 2.* Write the same three turns with the thread helper in the Python SDK.

```python
client = anthropic.Anthropic()

thread = client.beta.messages.thread(
    model="claude-opus-5-6",
    max_tokens=1024,
    system="You suggest simple recipes.",
)
thread.send({"role": "user", "content": "I have eggs and spinach."})
thread.send({"role": "user", "content": "I also have feta."})
third = thread.send({"role": "user", "content": "Give me the steps."})

for block in third.content:
    if block.type == "text":
        print(block.text)
```

*Task 3.* Does the `client.beta.messages.thread(...)` call contact the API?

*Answer.* It does not. It accepts the same fields as a Messages request and only creates the helper. The turns go out through `thread.send`.